**I added a tool halfway through a Claude Fable 5.2 conversation and got a 400. My retry loop hits the same error every time. What's going on?**

Your request failed the prefix check. On Claude Fable 5.2, each `thinking` block is valid only against what preceded it: the `system` prompt, the `tools`, and the earlier messages. Change any of those and then send the block back, and the request gets a 400 error. Editing `tools` is such a change.

Retries can't help, because the same request body contains the same mismatch. Fix the request: keep `tools` frozen for the session, and make tool changes with mid-conversation system messages on platforms that offer them.